**Q: A vendor ignored the response format we asked for and sent a two-line email. Does the claude-for-manufacturing plugin just throw that bid out, or what?**

It keeps it. The plugin's supplier-bid contract marks such a bid `conformance: off_format`, and the `supplier-quote-request` comparison lists it together with its `fields_missing`, the list of what the supplier failed to supply. The skill also drafts a restatement request asking the supplier to restate the bid. An excerpt from the Example Metalworks bid in the contract's worked example:

```yaml
conformance: off_format
fields_missing:
  - "unit price at 50 (quoted per lot)"
  - "currency"
  - "price validity"
restatement_requested: true
```

That bid's full list has ten missing items.